Moving from containers to small virtual machines, a developer at a pottery-kiln scheduling company plans to dump the launcher's variables into a file and hand the lot to each machine.

That would leak a key. In Claude Managed Agents (beta), the spawn script that `ant beta:worker poll --on-work` calls has `ANTHROPIC_ENVIRONMENT_KEY` in its environment. The key gives access to every session in the environment, and the agent's commands can read the worker's environment variables. The example script leaves it on the host and names five variables:

```bash
exec docker run --rm \
  -e ANTHROPIC_SESSION_ID -e ANTHROPIC_WORK_ID \
  -e ANTHROPIC_ENVIRONMENT_ID -e ANTHROPIC_BASE_URL \
  -e ANTHROPIC_WORK_SECRET \
  -v "/host/outputs/$ANTHROPIC_SESSION_ID":/workspace \
  your-image
```

Any replacement for `docker run` should pass only those five. The worker authenticates with the work item's secret, which requires `ant` CLI 1.32.0 or later in the sandbox (1.33.0 to use memory stores).